While tidying the manifest for the Claude PowerPoint add-in, an administrator at a design agency wonders what she can remove. Requests to Microsoft Foundry now go through the agency's gateway, so the resource name looks redundant, and she is unsure which key belongs in the configuration.

The resource name stays. When the Foundry direct connection is routed through a gateway with `azure_base_url`, `azure_resource_name` is still required and names the Foundry resource behind that gateway.

| Parameter | Value |
| - | - |
| `azure_resource_name` | The Foundry resource name |
| `azure_base_url` | The gateway base URL, such as `https://ai-gateway.example.com/foundry/anthropic` |
| `azure_api_key` | The key the gateway expects as `x-api-key` |

The third row depends on how people sign in. If the agency uses keyless sign-in, in which each user authenticates with a Microsoft Entra ID token, she omits `azure_api_key`.